**Help! An Owner revoked a CA on our Claude Enterprise MCP tunnel, and one of our clusters started failing every request right away. Will it recover if we wait?**

Waiting won't fix it. Revoking a certificate authority (CA) makes requests fail immediately on every install of the tunnel stack that still uses it, so that cluster most likely depended on the revoked CA. Service returns in one of two ways: an Owner (Owner or Primary Owner) adds the CA again, or you replace the CA on that install.

Check your other installs too, since any of them on the same CA fails the same way. Before the next revocation, print each install's CA fingerprint and compare it with the CAs under **Certificates** on the tunnel's page.